The Claude Code error `AWS default-chain credential resolve timed out` means the AWS default credential provider chain did not produce credentials within the allowed wait, which is `60000` milliseconds by default. A browser-based SSO sign-in with MFA through a wrapper like `aws-vault` can legitimately take longer. On Claude Code v2.1.207 or later, the wait is extended with the environment variable `CLAUDE_CODE_AWS_CHAIN_RESOLVE_TIMEOUT_MS`, which covers Amazon Bedrock, the Mantle endpoint and Claude Platform on AWS. This `settings.json` entry allows three minutes:

```json
{
  "env": {
    "CLAUDE_CODE_AWS_CHAIN_RESOLVE_TIMEOUT_MS": "180000"
  }
}
```